# Does Anthropic Train on Claude Code Data? It Depends on the Account

Whether work done in Claude Code can become training data for future Claude models is decided by the kind of account behind the session. Anthropic separates accounts into two groups.

**Consumer accounts** are the Free, Pro, Max, and Ultra plans. Each person on these plans gets a setting that allows their data to be used to improve future Claude models. While the setting is on, Anthropic trains new models on data from the account, and that includes Claude Code sessions run from the account.

**Commercial accounts** are the Team and Enterprise plans, the API, third-party platforms, and Claude Gov. The default here points the other way: Anthropic does not train generative models on code or prompts sent to Claude Code under commercial terms. One exception exists, which is a customer who has chosen to supply data for model improvement.

The Development Partner Program is an example of that choice. Participation requires an explicit opt-in, and an organization admin can give it on behalf of the organization. After opting in, Anthropic may train its models on the materials provided. The program is open only to users of Anthropic's first-party API. Customers who reach Claude through Amazon Bedrock or Google Cloud's Agent Platform cannot join.

The legal documents are also divided by account type. Team, Enterprise, and API users fall under the Commercial Terms of Service (anthropic.com/legal/commercial-terms). Free, Pro, Max, and Ultra users fall under the Consumer Terms (anthropic.com/legal/consumer-terms). The Privacy Policy (anthropic.com/legal/privacy) is read together with whichever set of terms applies.